Expiry monitoring belongs on the task list of any team that hosts a Claude Platform MCP tunnel (research preview) with Docker Compose. The operator is responsible for tracking when the server certificate runs out and for replacing it in time. If the deployment uses programmatic access, change into the `mcp-tunnel/` deployment directory and have the setup component issue the renewal through its `renew-cert` command:

```bash
docker compose run --rm setup renew-cert --output=dir:/data
```